**Questions Educators Ask About Claude Academy's Course on Teaching AI Fluency**

**Who is the first lesson for?**
"Welcome & approaches to teaching AI Fluency" is meant for educators who have prior experience working with the AI Fluency Framework and are ready to teach it to other people.

**How long does it take?**
The lesson runs 30 minutes. Its exercise, "Mapping Your Teaching Context," has an estimated time of 10 minutes.

**What will I be able to do afterward?**
You will be able to select and adapt approaches for teaching the Framework to your students, and to design learning experiences using them. There are four: linear, non-linear, focused and two-loops (loop-based). They offer different entry points for different student contexts and learning objectives.

**What happens in the exercise?**
You hold a conversation with an AI assistant to establish your teaching context and to explore how each of the four approaches might work for the students you teach.

**Do I have to use Claude?**
No. Many examples mention Claude for convenience, but nothing in the course requires a specific language model or a particular company's product. You can work with whichever AI assistant you prefer.

**Can I use more than one assistant?**
Yes. A combination of several different models or products is also fine.

**What comes after Lesson 1?**
The next lesson explores the Delegation-Diligence loop, a framework for responsible design and decision-making in AI collaboration.